**Briefing: the Search Quality Rater plugin**

Search Quality Rater is a plugin listed in the Claude plugin marketplace, at claude.com/marketplace/plugins/search-quality-rater. Devkind made it, and its listing carries the label "Anthropic verified".

The plugin evaluates content, and the standard that it applies is Google's Search Quality Rater Guidelines. Its listing states the purpose in one line: "Evaluate content against Google's Search Quality Rater Guidelines: E-E-A-T, Page Quality, and Needs Met ratings, with structured scoring and cited rationale."

That description has two parts. The first names the ratings from Google's guidelines that the plugin covers:

- E-E-A-T
- Page Quality
- Needs Met

The second part describes what the evaluation provides. The scoring is structured, and it comes with a cited rationale, meaning reasons that are backed by citations.

Three organizations are connected with the plugin, each in a different role. Devkind is the maker. Google is the company whose guidelines serve as the yardstick for the evaluation. Anthropic's name appears in the "Anthropic verified" label on the marketplace listing.